**`listSubkeys` and the subagent functions**

`listSubkeys` is an optional method on a Claude Agent SDK `SessionStore`, the adapter that mirrors transcripts to external storage. Two TypeScript functions depend on it to different degrees. `listSubagents({ sessionStore })` requires the adapter to implement it. `getSubagentMessages({ sessionStore })` uses it when available and, when it is undefined, falls back to the direct subpath, which for a subagent transcript is `subagents/agent-<id>`.

```typescript
listSubkeys?(key: {
  projectKey: string;
  sessionId: string;
}): Promise<string[]>;
```